Claude Models on Google Cloud (Anthropic managed) relies on Google Cloud IAM (Identity and Access Management) to decide who may call what. Each API route is tied to exactly one permission, and that permission comes from the `claude.googleapis.com` service. When the caller lacks the permission that the route requires, the response is an HTTP 403 error, and Google Cloud is the party that returns it.